# How Zoom Reaches a Team Chat or Chatbot Webhook

The Zoom plugin is a partner-built Claude plugin in Anthropic's knowledge-work-plugins GitHub repository, made for planning, building and debugging Zoom integrations. Its team-chat skill contains a deployment guide for Team Chat and Chatbot integrations, and the first requirement in that guide concerns the network.

A webhook is a request that a service sends to an application's address when something happens, and the webhook endpoint is the address that receives it. Because Zoom is the party making the call, the guide requires that Zoom be able to reach the endpoint, which it spells out as public HTTPS. An address that answers only on a developer's own machine does not satisfy this, and neither does a public address served over plain HTTP.

The guide gives one piece of related advice for each environment.

In production, it recommends running the app behind a reverse proxy for TLS termination. A reverse proxy is a server that accepts incoming requests and forwards them to the application behind it. TLS is the encryption layer of HTTPS, and terminating it at the proxy means that the encrypted connection ends there. The guide files this under its recommended production setup, whereas public HTTPS reachability is listed as a basic requirement.

For local testing, the guide says to use a tunneling tool, which exposes the local development host over HTTPS so that webhooks can be tested against code running on that host. No particular tunneling tool or proxy product is named in the guide.